**Q: When Claude finishes, does Vertex AI send my server only the text? I'd like to track how much we're consuming.**

It sends more than text. Once generation completes, Google Cloud's Vertex AI returns a response to your server with three parts:

- **Message:** the text Claude generated.
- **Usage:** the count of input and output tokens, the chunks into which text is broken.
- **Stop reason:** why the model stopped generating.

Your server forwards the generated text to your web or mobile app, where it appears in the chat interface. The other two parts are response metadata: usage gives you the token counts to monitor consumption, and the stop reason helps you understand the model's behavior.